**Q: If I give Claude Cowork a long job, I can quit the app and check back later, correct?**

Not quite. Claude Cowork does support long-running work, which Anthropic's product guide describes as working on a task for as long as it takes. The guide attaches a condition, though: "Keep the app open and come back to finished work." You can step away and return when the task is done, but the app is meant to stay open in the meantime. For Cowork, the app in question is the Claude desktop app, which is where the guide says Cowork runs.